Changing who owns a Zoom account through the API is an update on the `owner` resource, and either of two scopes applies: `account:update:owner:master` or `account:update:owner:admin`. An unsuffixed version is not listed. The Zoom plugin, a partner-built Claude plugin for Zoom integrations published in Anthropic's knowledge-work-plugins repository, gives these values in its granular OAuth scopes reference.